Apps that keep records, files, or sign-ins get a planning step before a single line of code is written. During that step the user takes part in planning three things: the database, the storage, and the sign-in. This order of work is described in the Claude marketplace listing for the Control Plane plugin, which ties it to apps of that kind.